An identity engineer at an e-learning company gets a request from Claude on behalf of someone who wants to use their Claude account. Her authorization server needs a signed statement of who that person is before it can go further.

In sign-in with Claude, a beta option for remote connectors with a Verified listing, her server obtains it by sending its own sign-in request to `auth.claude.com`. The request is an OpenID Connect authorization code flow with PKCE, and it has three steps. Her server sends the request, the person approves it at `auth.claude.com`, and her server exchanges the returned code for a signed ID token.

The ID token holds the details that the person approved, including the `sub` claim, a user identifier that stays the same each time the person signs in through her OAuth app.